**I was going to paste my Google access token into a `.env` file like an API key and reuse it for plain HTTP calls to Claude Models on Google Cloud (Anthropic managed). Any problem?**

Yes: these access tokens are short-lived, so a saved copy won't last. Generate a new one when you need it instead of storing it.

For raw HTTP calls to Claude Models on Google Cloud (Anthropic managed), the token comes from Application Default Credentials (ADC), Google's mechanism for supplying credentials to your code. On a machine with the gcloud CLI installed, this command prints one:

```bash
gcloud auth application-default print-access-token
```

Send the result in an `Authorization: Bearer` header, with no `x-api-key` header. For local development, `gcloud auth application-default login` sets up ADC first.